Imagine that a user picked an approach earlier in a conversation and that certain facts were settled along the way. A later reply that derives those facts again, argues the choice anew, or walks through paths the model will not take is showing overplanning. The anti-overplanning prompt for Claude Fable 5, intended for ambiguous tasks, tells the model not to "re-derive facts already established in the conversation," not to "re-litigate a decision the user has already made," and not to "narrate options you will not pursue in user-facing messages." Thinking blocks are explicitly left out of these rules.